`audioOptions`, `videoOptions` and `sessionIdleTimeoutMins` are three fields in the minimal React Native `joinSession` example of the Zoom plugin, a partner-built Claude plugin in anthropics/knowledge-work-plugins. The first two are nested objects: `audioOptions` is `{ connect: true, mute: false }` and `videoOptions` is `{ localVideoOn: true }`. The third is the session idle timeout for the Zoom Video SDK session, expressed in minutes, which the example sets to 40.

```ts
await zoom.joinSession({
  sessionName: 'my-session',
  token: '<VIDEO_SDK_JWT>',
  userName: 'Mobile User',
  audioOptions: { connect: true, mute: false },
  videoOptions: { localVideoOn: true },
  sessionIdleTimeoutMins: 40,
});
```